Five tools, `Bash`, `Glob`, `Grep`, `Read` and `Task`, are allowed to the pull request review command in the pr-review-toolkit plugin. They are listed under `allowed-tools` in the frontmatter, the settings header of the command file, next to the argument hint `[review-aspects]` and the description "Comprehensive PR review using specialized agents". The optional aspects arrive in the body of the file through this line:

```
**Review Aspects (optional):** "$ARGUMENTS"
```

The command configured this way is `review-pr`, invoked as `/pr-review-toolkit:review-pr`.